**We're on a Claude Team plan. Who can actually open a Claude Code session that I share, and does it matter that our repos are private?**

On Team and Enterprise plans, a session has two visibility options, **Private** and **Team**. Once you share it as **Team**, other members of your claude.ai organization may be able to open it.

Private repositories matter differently for the two session types. To open a shared cloud session, a recipient needs access to each of that session's private repositories through their connected GitHub account. A Remote Control session doesn't come with that assurance: members who lack repository access may be able to open its link. Before sharing a Remote Control session, consider whether its contents are fine for organization members who can't read the repository.